Claude can write a script that programmatically inserts tracked changes and comments into a contract file. The output is an editable document. In it, the user can see the exact language changes that Claude proposes, accept or reject the suggested edits, and share the markup with their team. This is how a contract review in Claude becomes a working redline instead of a list of recommendations.